Anthropic's approval stands between a request and legacy zero data retention (Legacy ZDR) on one of the cloud platforms where Anthropic is the data processor, and only eligible customers can obtain it there. The same platform counts as an eligible service under HIPAA readiness, which protects protected health information, once a customer satisfies the HIPAA readiness requirements specific to it. The platform with these terms is Claude in Microsoft Foundry.